**Settings in the complete Zoom Cobrowse customer example**

The complete customer example in the Cobrowse get-started guide of the partner-built Zoom plugin for Claude configures the Zoom Cobrowse SDK with annotation on for both roles: `allowAgentAnnotation` and `allowCustomerAnnotation` are each `true`. Its `piiMask` uses the mask type `"custom_input"`, and `maskCssSelectors` names the fields to mask. The selector `.sensitive-field` is a sample value.

```javascript
const settings = {
  allowAgentAnnotation: true,
  allowCustomerAnnotation: true,
  piiMask: {
    maskType: "custom_input",
    maskCssSelectors: ".sensitive-field"
  }
};
```